Choosing which Workspace to list members for happens in the URL itself when calling List Workspace Members on the Claude API. For a Workspace with the ID `wrkspc_01AbCdEfGhJkLmNpQrStUvWx`, the request looks like this:

```
GET /v1/organizations/workspaces/wrkspc_01AbCdEfGhJkLmNpQrStUvWx/members
```

The string placed after `workspaces/` identifies the Workspace. That value is the endpoint's single path parameter, and its name is `workspace_id`.